# Questions from MCP server authors about the MCP Inspector TUI

The TUI is the terminal interface of the MCP Inspector. These answers cover how it treats the schemas and text that a Model Context Protocol server sends.

**Where does a tool's input form come from?**
The TUI builds it from the tool's input schema when you press Enter on the tool in the Tools tab, and the tool is executed from those form-like inputs.

**How can users choose several values from a fixed list?**
Declare the argument with `type: "array"` and `items.enum`. The form presents it as a multi-select in which Enter opens the field, Up and Down move, Space toggles a value, and Enter saves.

**Are array length limits respected?**
Yes. The multi-select displays `minItems` and `maxItems` while it is being edited, and both are checked before the call goes out.

**Why is there a symbol beside my tool?**
Its schema has a portability problem. Red `!` is the marker for a construct that a shipping client refuses, and yellow `?` is the marker for a construct that is handled unevenly. Select the tool and read the details pane, where each finding comes with a suggested fix.

**My tool result contains terminal control characters. Why do they print literally?**
The TUI escapes them as visible text on purpose, so that no server can rewrite the user's terminal. The rule covers everything displayed from a server: names, descriptions, results, resources and error messages.